**Timeline of a statement in the Amazon Redshift Data API**

This sequence traces one statement as the redshift-api skill in Anthropic's claude-tag-plugins repository describes it. Progress is read with `DescribeStatement`, whose request is `{"Id": "..."}`.

**Submission.** `ExecuteStatement` returns an `Id`. Two fields sent at this point matter later: `ClientToken`, an idempotency key of 1–64 characters, and `WithEvent`.

**In progress.** `Status` begins at `SUBMITTED`, moves to `PICKED` and then to `STARTED`. Until the statement finishes, `ResultRows` reports `-1`.

**End state.** The status becomes one of `FINISHED`, `FAILED` or `ABORTED`. `Error` stays empty on success and holds the SQL error message on `FAILED`. If the request set `WithEvent: true`, an EventBridge event is published when the statement finishes.

**Reading the outcome.** A finished statement reports fields like these:

```json
{
  "Id": "...", "Status": "FINISHED",
  "Duration": 3141592653, "ResultRows": 1234,
  "HasResultSet": true, "RedshiftQueryId": 678, "Error": ""
}
```

`Duration` is measured in nanoseconds, so 3141592653 is a little over three seconds. A `HasResultSet` of `false` would indicate nothing to fetch, which is the case for DDL/DML such as INSERT, UPDATE and CREATE.

**Tuning afterward.** `RedshiftQueryId` cross-references `SYS_QUERY_HISTORY` / `STL_QUERY` for query tuning.

**Within 8 hours.** A retry of `ExecuteStatement` with the same `ClientToken` returns the original `Id` instead of running the statement a second time.